**The Restart Claude button and crash recovery**

Restart Claude is a button that Claude Desktop v2.110.0 (2026-09-15) put on the error screen shown after repeated crashes or failed starts. The same release changed that screen to say what happened. It also changed the timing of crash recovery: the app began waiting progressively longer between retries, where earlier versions had retried immediately.